The number of tool calls (individual uses of a tool, such as a search) that a query needs is a practical way to choose between two Claude features. A factual query answerable with one or two of them belongs to web search. A job of comprehensive information gathering that takes five or more, over 1-3 minutes, is what Claude's research feature is optimal for.